**True or false: five claims about Claude Platform changes of spring 2026**

**"High-resolution images on Claude Opus 4.7 need a beta header."** False. From April 16, 2026, high-resolution image input on Opus 4.7 was automatic. The long-edge maximum went from 1,568 pixels to 2,576, for better results in computer use, screenshot understanding and document analysis.

**"Larger images on Opus 4.7 can consume more tokens."** True. An image might take up to approximately 3x more image tokens than it did on prior models.

**"`xhigh` is the top effort level on Claude Opus 4.7."** False. When it was added on April 16, 2026, `xhigh` was placed above `high` and below `max`. It was tuned for long-running agentic and coding work, meaning tasks over 30 minutes with token budgets in the millions, and it required no beta header.

**"Amazon Bedrock customers must ask an account executive for access to Claude in Amazon Bedrock."** That held for the research preview of April 7, 2026, which ran in `us-east-1`. On April 16, 2026, the offering opened to all Bedrock customers. Claude Opus 4.7 and Claude Haiku 4.5 could be reached self-serve from the Bedrock console via the Messages API endpoint `/anthropic/v1/messages`. Coverage extended to 27 AWS regions, with both global and regional endpoints.

**"Events in Claude Managed Agents can be selected by when they were created."** True since May 6, 2026. Claude Managed Agents, the beta managed harness for running Claude as an autonomous agent, gained further filtering and sorting options that day. Events became filterable by creation time and by type, and sessions became filterable by status.